**What an MCP server can expose to Claude**

An MCP (Model Context Protocol) server can expose three kinds of things to Claude: tools, prompts, and resources. For tool results, which are what a tool call returns, Claude supports text and image-based content. For resources, Claude supports text and binary content. Resource subscriptions are a separate MCP feature that Claude doesn't yet support.